Priya, a freelance developer, has typed out a small sample app for Zoom and wants to see it run from her laptop. She is following the Hello World Zoom App quick start, an Express backend with an SDK frontend, in the `zoom-apps-sdk` skill of the Zoom plugin for Claude (repository anthropics/knowledge-work-plugins). It gets the app running in five steps, with Node.js 18+ and an ngrok account (the free tier works) as prerequisites:

```bash
# 1. Install dependencies
npm install

# 2. Start ngrok tunnel
ngrok http 3000

# 3. Copy the https URL (e.g., https://abc123.ngrok.io)

# 4. Update .env with ngrok URL
# ZOOM_APP_REDIRECT_URI=https://abc123.ngrok.io/auth

# 5. Start server
npm run dev
```

The tunnel targets port 3000 because `server.js` listens on `process.env.PORT || 3000`. The tunnel comes before the server so that its https address can go into `.env` first. The `dev` script in `package.json` runs `nodemon server.js`.